**Betas pass straight through on Claude Platform on AWS with the `anthropic-beta` header, so every beta should work. Any exceptions I should know about?**

There are exceptions. The `anthropic-beta` header does give access to beta features as on the first-party Claude API, yet three betas are not currently available on Claude Platform on AWS:

- linked billing
- workload authorization grants
- signing in with Claude

Only the last one comes with a stated alternative. An app that should support signing in with Claude has to be created in an organization on the first-party Claude API, not in your Claude Platform on AWS organization. If a design depends on linked billing or workload authorization grants, don't plan it around Claude Platform on AWS while they remain unavailable there.